A DevOps contractor wants sessions on a Claude Code self-hosted runner to use a particular folder for a repository, and the folder he has in mind sits inside the runner's base folder. He asks whether that is allowed.

The option is `--repository-folder`, added in 2.1.328 to name the folder that sessions use for a repository at `--capacity 1`. Claude Code 2.1.329 changed it to take most folders in the base folder at `--capacity 1`, so his choice can work at that capacity.

Two limits come with the change. When capacity is above 1, a folder inside the base folder stops start-up. A session for another repository that overlaps such a folder is refused.